`get_hierarchy`, one of the tools in Claude's ICD-10 connector, retrieves the full code family tree under a category prefix. The tree shows parent-child relationships between codes and the progression of complications. Given the prefix "E11", for example, the tool returns all 117 Type 2 diabetes codes.